A question about which stocks sit in a linked investment account, or what rate a linked loan carries, can't be answered from the data Claude reads, because holdings, trades, rates, and terms are left out. What Claude does get for investment accounts, loans, and cards is the balance and any credit limit. This holds even if a consent screen from Plaid, the service linking apps to banks, mentioned investment, credit, and loan data. The boundary applies to Personal Finance, Claude's US-only beta for Pro, Max, and Ultra plans.